`AnthropicOkHttpClient`, found in the package `com.anthropic.client.okhttp`, is the class a Java program uses to obtain its Anthropic client. Calling its `fromEnv()` method is the default initialization in the Anthropic Java SDK. The method reads credentials from the environment, which means no API key is written in the source code.

```java
import com.anthropic.client.okhttp.AnthropicOkHttpClient;

var client = AnthropicOkHttpClient.fromEnv();
```

Calls to Claude Managed Agents (beta), such as `client.beta().agents().create`, are then made on the resulting `client`.